For scheduled deployments in Claude Managed Agents, `async_tools` is accepted both at create and on update. The field lets an agent keep working while tool calls run. Each run's session copies the deployment's value, which means an edit takes effect from the next run. The API checks that the models involved support async tools when you turn the field on, and it repeats that check if you change the deployment's agent while the field is on.